Route-dependent prompts and tool lists are a break under preserved thinking on the Claude API whenever one model prefix-checks another model's thinking blocks. The prefix check asks whether the conversation before a replayed block is unchanged. Holding each model's own prompt or tool set fixed does not help, because the values still differ from one route to the other. In that situation both models must receive the same `system` and the same `tools`.